Aisha inherited a shell profile from a former teammate. Now and then her Claude Code turns end right at the start with `API Error: Content block already closed`, which her colleagues on current versions don't see.

The profile sets `CLAUDE_CODE_DISABLE_NONSTREAMING_FALLBACK`. Responses stream as a series of events, and when one is dropped, duplicated or damaged before anything has completed, Claude Code normally re-sends the request without streaming. That variable turns the fallback off, so the turn ends with an error that depends on the fault:

* Dropped event: `API Error: Content block not found`
* Duplicated event: `API Error: Content block already closed`
* Damaged event: `API Error: Stream event unreadable`, or the parser's raw error

Removing the variable restores the non-streaming re-send for this case.